A hotel group's automation emails staff that "the new plugins are live" as soon as a dry run of the repository comes back clean. One week, a promised plugin never reaches anyone.

The dry run is marketplace validation in the Claude Enterprise Plugins API (`validate_repository` or `validate_archive`). It performs only the content checks that a synchronization begins with, and it runs no content scan. `valid: true` means that `marketplace.json` is well-formed and `plugin_errors` is empty. A plugin with no errors in the report can still fail, or be skipped, when the marketplace actually synchronizes. Files that the content scan cannot check are one example: validation raises no error for them.

The automation should treat a clean report as permission to proceed. The announcement should wait until after the synchronization, once the plugin has been confirmed through `GET /v1/organizations/plugins/{plugin_id}`.